**Q: The draft findings have bracketed labels after the legal citations. What do they mean, and can I ask for a cleaner version without them?**

Those are source tags required by the diligence-issue-extraction skill in the corporate-legal plugin of Anthropic's claude-for-legal repository. Citations from a legal research connector get `[Westlaw]`, `[CourtListener]` or the MCP tool name. Web-search citations get `[web search — verify]`, and citations recalled from training data get `[model knowledge — verify]`. Those from the virtual data room (VDR), deal-team memos or outside-counsel feedback get `[user provided]`. Document citations such as a VDR path, Bates number or filename keep their native reference.

The skill says citations tagged `verify` carry higher fabrication risk and should be checked first. On removing them, its instruction to Claude is "Never strip or collapse the tags."